An engineer at a weather-monitoring nonprofit serves three kinds of things from her MCP (Model Context Protocol) server: written station reports, structured lists and some binary files. A teammate building the client asks how he is supposed to tell them apart.

MCP resources, which expose server data to clients, can return data of any type, including strings, JSON and binary. In the MCP Python SDK, the `mime_type` parameter of the `@mcp.resource()` decorator gives clients a hint about what kind of data comes back.

She sets `mime_type="text/plain"` on the resource for written reports and `mime_type="application/json"` on the one for structured lists. For the binary files she uses the valid MIME type matching their format, since any valid MIME type is accepted.